**Q: Is there an API call to change how Claude Code managed settings are handed out across our org? I'd like to flip the mode and reshuffle group priority without a half-applied state in between.**

A single call does both. In the Claude API, the Update Claude Code Managed Settings Configuration endpoint changes your organization's managed settings mode (`organization` or `rbac_groups`), the RBAC (role-based access control) Group order, or both:

```
POST /v1/organizations/claude_code/managed_settings/configuration
```

The write is atomic, so a mode change and a reorder sent together are applied as one. The endpoint is part of the Claude Code Managed Settings API, which is in beta for Claude Enterprise organizations only. Send the header `anthropic-beta: ce-claude-code-managed-settings-2026-10-06` and authenticate with an organization-level Admin API key that has the `write:claude_code_managed_settings` scope.